**`acme-guard/hooks/register.js`: blocking process calls in Claude Code mods**

`acme-guard/hooks/register.js` is an example JavaScript policy mod for Claude Code. It stops any user's mod (a plugin that runs code) whose own code calls `$.process.run` or `$.process.spawn`, and lets the rest of that plugin load:

```javascript
export function register(on) {
  on('plugin.register', async ($, e, next) => {
    const blocked = e.uses.calls.filter((c) => ['process.run', 'process.spawn'].includes(c))
    if (e.tier === 'user' && blocked.length > 0) {
      if (e.provides) return next({ ...e, provides: { ...e.provides, modules: [] } })
      return { refuse: 'Acme policy: mods may not call ' + blocked.join(', ') }
    }
    return next(e)
  })
}
```

The `e.provides` branch applies on v2.1.326 or later, and the `refuse` branch handles earlier versions.